A game studio's asset pipeline agent bakes level lighting, which takes minutes. Its developer wrote a `check_progress` tool so that Claude could poll the job whenever it had nothing better to do.

The Claude Messages API provides the wait tool for this moment. It belongs to async tools, where the application answers a slow call right away with `status: "running"` and sends the real result later. The wait tool has to be declared in `tools`:

```json
{ "type": "wait_20261101", "name": "wait" }
```

Claude calls `wait` when it has nothing else to do or say until a result arrives. The application answers that call, so the waiting happens on the application's side. When the bake finishes, it sends both results (`toolu_02` is the `wait` call, `toolu_01` the bake):

```json
{ "role": "user", "content": [
  { "type": "tool_result", "tool_use_id": "toolu_02", "content": "A result arrived." },
  { "type": "tool_result", "tool_use_id": "toolu_01", "content": "Lighting baked for level 3." }
] }
```